`citations.enabled` switches citations on or off for a `search_result` block. The general schema treats `citations` as optional and disabled by default, but Claude's Managed Agents requires the field on each block, and `enabled` should be set to `true`. Meeting that requirement still doesn't produce citations in `agent.message` events.

```json
{
  "type": "search_result",
  "source": "https://example.com/article",
  "title": "Article Title",
  "content": [
    { "type": "text", "text": "The actual content of the search result..." }
  ],
  "citations": { "enabled": true }
}
```